A platform engineer named Wen is asked a simple question by her manager: when developers hand work to Claude Code in the cloud, whose machine actually runs the commands, and who secures it? Part of the company wants those jobs on in-house servers.

The answer depends on routing. By default, a Claude Code cloud session executes its shell commands and file edits inside an isolated virtual machine (VM) that Anthropic manages. If the organization routes sessions to a self-hosted environment instead, they run on the organization's own infrastructure. In that case isolation, network egress and git credentials become the deployment's responsibility. If Wen's company chooses self-hosting, her team has to plan and own those three areas itself.